**My external key validation came back as a failure. Where do I see why? And my parser choked on a null in a different run, what's that about?**

Both questions come down to the `error` field. In a response from the Claude API's Validate External Key endpoint (beta organization API), `error` is a string or null. When `status` is `failure`, meaning the encrypt/decrypt roundtrip against your KMS (key management service) key failed or timed out, `error` contains the error message, so that is the field to read or log. In any other case `error` is null, which means a run whose `status` is `success` has a null `error`. Make your parser accept null there.